`env -u ANTHROPIC_BASE_URL -u ANTHROPIC_API_KEY -u ANTHROPIC_AUTH_TOKEN` is the prefix for every `docker compose` command when a self-hosted Claude Managed Agents server on Docker Compose reaches a model gateway through those three variables. It keeps your shell's values out of the command. That matters because the variables belong in `.env`, and a value in the shell overrides the one in that file. After you edit `.env`, apply it with `up -d`, because a restart doesn't reread the file:

```bash
env -u ANTHROPIC_BASE_URL -u ANTHROPIC_API_KEY -u ANTHROPIC_AUTH_TOKEN docker compose up -d
```